# Choosing where a workspace goes when it leaves its bucket: Claude Console guide

A workspace that uses Enterprise Frontier Safeguards (EFS, in beta) with customer-owned storage keeps its Sealed Safety Data in a bucket in your own cloud account. To move the workspace off a Google Cloud bucket in the Claude Console, open the workspace's Data retention page and pick one of three destinations.

| Choice | What to know |
| --- | --- |
| Another bucket under **Sealed Safety Data storage** | Talk to your Anthropic account team before selecting it. |
| The **Anthropic managed** card | The workspace leaves EFS, and Anthropic Human Review can be turned back on by this choice. |
| The **Legacy ZDR** card (Legacy Zero Data Retention), if listed | The workspace leaves EFS. |

When the **Anthropic managed** card can't be selected, your organization's policy for new workspaces has to change first.

Weigh the **Legacy ZDR** card with care on Claude Models on Google Cloud (Anthropic managed). There, the way to use EFS again after that choice is to create a new workspace on the **Enterprise Frontier Safeguards** card.

Two checks apply whichever destination you pick. Before the change, answer the workspace's open Safety Cases and let them close, since a response file might go unread by Anthropic once the bucket has been changed or removed. Before saving, look at the second storage setting, **Safety Case and Transcript storage**. If it still names the old bucket, change it as well, and then save. Repeat the process for each workspace on the bucket.